# Worked example: mapping a sub account's phone setup to `phone:master` APIs

Suppose a developer is planning an app that sets up Zoom Phone for a sub account's new office. The classic OAuth scopes reference in the Zoom plugin for Claude (`partner-built/zoom-plugin`, anthropics/knowledge-work-plugins) shows which planned tasks have an API associated with `phone:master`, the scope for viewing and managing all sub accounts' Zoom Phone information.

**Numbers.** The plan begins with adding BYOC or peering phone numbers, then listing, updating and assigning numbers. Each task has an associated API, and so do listing BYOC SIP trunks and ported numbers.

**Equipment.** The app generates activation codes for common areas and adds a Zoom Room to Zoom Phone. Later upkeep is covered too: updating or deleting a device, rebooting a desk phone and listing firmware update rules.

**Incoming calls.** "Create a call queue", "Add members to a call queue" and "Assign numbers to a call queue" build a queue, which can afterwards be listed, deleted or checked for recordings. Shared line groups can be updated or deleted and their policies changed. Auto receptionists can be listed and fetched, and an auto receptionist policy updated.

**Emergency services.** "Add an emergency address" records the office address, with list, update and delete APIs alongside it. Emergency service locations can be batch added and updated. The scope also lists tracked locations, nomadic emergency services users and real-time location for IP phones.

**Calling rules.** Finally, the app creates a blocked list, updates outbound calling countries or regions for the account or a user, and adds numbers for customized outbound caller ID. Related APIs handle extension inbound block rules, outbound calling exception rules (user, site and common area level), monitoring groups, phone roles, and account and user policies.

Every task in this plan appears under `phone:master`.